**Changing tone or format in Claude Code, or dropping the software engineering defaults**

Putting notes in CLAUDE.md, the file of persistent instructions loaded each session, supplies project context next to Claude Code's default instructions, which stay in place. To shape the tone, format, or behavior of responses, you change the instructions that Claude Code itself passes to Claude. The configuration for that is an output style. A custom one contributes instructions of its own and is able to omit the default software engineering instructions.